A session cap of $25.00 on a Claude Managed Agents deployment appears in Terraform as "2500", one of $5 as "500", and one of fifty cents as "50". The figure counts minor currency units (cents for USD), has no leading zeros, and is kept as an integer decimal string to rule out float rounding. The field holding it is `budget.limit.max_list_cost.amount` on the `anthropic_beta_deployment` data source in the public beta Anthropic Terraform provider.

```hcl
locals {
  amount = data.anthropic_beta_deployment.example.budget.limit.max_list_cost.amount
}
```